# Decision guide: fix a Claude Tag channel yourself, or ask someone?

Two channel problems with Claude Tag, the `@Claude` app in Slack, each have fixes that start in Slack and a fix that needs someone who manages your claude.ai organization.

## Claude is blocked because the channel has guests

Organizations restrict Claude in channels with Slack guest accounts by default. Start with one question: does the work need workspace search?

- **Search is needed.** Remove the guests or move to a channel without any. Nothing else restores search. To find guests, open **Channel details** → **Members** and filter by "guests"; their profiles show a **guest** badge.
- **The guests must stay, and replies are enough.** Ask a claude.ai organization owner to change the guest setting for the channel. It is in Claude Tag settings under Advanced → "Allow Claude to work in channels with guests". The owner chooses between replies with only the channel's own setup and replies with full access. Either way, Claude can't search the workspace from that channel.

Test any of these by mentioning Claude in the channel and looking for a reply.

## Claude answers top-level messages that didn't mention it

- **First choice.** Post `@Claude only respond in this channel when someone @-mentions you` as a top-level message, outside any thread. Claude confirms, and the change applies channel-wide rather than to your messages only.
- **Claude doesn't confirm.** Follow the **Configure** link in the footer of any Claude reply in that channel, switch off **Respond automatically**, and click **Save**.
- **The Configure page reports that an admin locked the settings.** An admin has to turn automatic replies off for the channel, so send the request to them.